**Writing a relative path to a plugin in a Claude Code marketplace**

To point a marketplace entry at a plugin folder under the marketplace root, begin the path with `./`:

```json
"source": "./my-plugin"
```

The prefix can be skipped in only two cases, when the source is `"."` and when it is a bare name under `metadata.pluginRoot`. Outside those cases, an unprefixed path in `marketplace.json` makes `claude plugin validate` fail. Claude Code v2.1.285 and later report it as `plugins.i.source: Invalid string: must start with "./"`, while older releases showed `Invalid input`.